**Which models can run the browser use tool on Bedrock's bedrock-runtime?**

Thirteen models support Claude's browser use tool on Amazon Bedrock (bedrock-runtime), all through the Messages API:

- Claude Fable 5.2, Claude Fable 5.1 and Claude Fable 5
- Claude Mythos 5.2 and Claude Mythos 5.1
- Claude Opus 5.6, Claude Opus 5.5, Claude Opus 5 and Claude Opus 4.8
- Claude Sonnet 5.6, Claude Sonnet 5.5 and Claude Sonnet 5
- Claude Haiku 5.5

The tool lets Claude navigate, read and act on webpages in a browser that your application operates. To declare it, put one `browser_toolset_20260801` entry, without a `name`, in the request's `tools` array. The platform listed simply as Amazon Bedrock has a separate, different model list.